A photographer's desktop cataloging app comes with a small program that exposes the photo library over Model Context Protocol (MCP). It is launched as a command on the same machine and has no URL, so the developer is unsure how to reach it before involving Claude.

The Claude API's `mcp_servers` parameter is for remote servers accessible by URL. Local ones are handled through the Anthropic TypeScript SDK's MCP helpers (beta path `@anthropic-ai/sdk/helpers/beta/mcp`), with the app opening the connection itself. Both pieces for that come from `@modelcontextprotocol/sdk`: a `StdioClientTransport` that names the command and its arguments, and a `Client` with a name and version.

```typescript
import { Client } from "@modelcontextprotocol/sdk/client/index.js";
import { StdioClientTransport } from "@modelcontextprotocol/sdk/client/stdio.js";

const transport = new StdioClientTransport({ command: "mcp-server", args: [] });
const mcpClient = new Client({ name: "my-client", version: "1.0.0" });
await mcpClient.connect(transport);
```

After `connect` resolves, `mcpClient` can fetch prompts, tools and resources, which helpers such as `mcpTools` convert to Claude API types.